After a trade show, Kwame has scraps of information about three buyers. He remembers one person's name and employer, he has an email address for the second, and he saved a LinkedIn profile link for the third. He wants to phone all of them.

Each scrap is a valid starting point for the Lusha plugin for Claude. Lusha, a business contacts database, offers an email finder and phone lookup that returns emails, direct dials and mobile numbers. The lookup can begin from a name and company, from an email address or from a LinkedIn URL.

Kwame gives Claude whichever detail he holds for each buyer and asks for the missing contact information. Because revealing a contact uses Lusha credits, he is shown the cost of each reveal before a credit is spent.